# How to extend Claude beyond Google Calendar

Once Google Calendar is connected in the Claude apps, Claude can answer questions about meetings and availability and can add, change or delete events. Bringing in another service means adding a connector for it, a connector being the link between Claude and one outside service. The place to look is the Connectors directory in claude.ai.

1. **Name the service that holds what you need.** If you want Claude to go through files stored in Google Drive, for instance, the service is Drive.
2. **Open the directory.** It is at https://claude.ai/customize/connectors.
3. **Browse the listings.** Two kinds of integration appear in the directory: verified ones and community ones. You can browse both.
4. **Find the connector for your service and connect it.** In the Drive example, that is the Google Drive connector, which lets Claude search your Drive files and read them.

The Google Calendar setup shows what connecting looks like for one listing. You select **Google Calendar** to open its page, then select **Connect**, **Connect to Claude** or **Add**, whichever label is shown. Next you sign in to Google and grant the requested permissions. When you are back in Claude, Google Calendar appears among your connectors at https://claude.ai/customize/connectors/yours with no **Connect** button. On Team and Enterprise plans, Google Calendar is missing from the connector list until an Owner or Primary Owner enables it for the organization.

With both Google connectors added, each has its own job. Google Calendar tells you when the budget review takes place and who is attending, while Google Drive lets Claude find and read a budget file that you keep in Drive.